Tomasz has just become tech lead of a four-person mobile backend team. His week holds a schema change, a new checkout screen hidden behind a toggle, and a Friday release. He wonders which of these moments call for a formal readiness check.

The description of the deploy-checklist skill, which ships in the Engineering plugin of Anthropic's knowledge-work-plugins repository, lists four occasions for using it. One is being about to ship a release. Another is deploying a change that carries database migrations or feature flags. A third is verifying continuous integration (CI) status and approvals before going to production. The last is documenting rollback triggers, the conditions for undoing a deploy, ahead of time.

Each item on Tomasz's calendar fits one of them, so he runs `/deploy-checklist` with the service or release name before each deploy.